All the servers behind a regional football league's match-report writer sit in one part of the world, and the team likes its model calls to stay there too. A teammate proposes `global.anthropic.claude-sonnet-5-6` as the new Amazon Bedrock model ID for Claude Sonnet 5.6.

That ID would not hold the traffic in place. The first word, `global`, is a prefix that permits AWS to route requests worldwide. Keeping requests inside a single geography on Amazon Bedrock requires that geography's own prefix.

The order of work matters here. Claude Sonnet 5.6 might not take the prefix that the team needs, so the developer checks which prefixes the model takes before changing anything. If worldwide routing turns out to be acceptable, the `global` ID can be used as written.